**Decision guide: choosing charts for a Claude for Legal dashboard**

The dashboard template in Anthropic's claude-for-legal repository (`references/dashboard-template.md`) offers three kinds of chart and says to pick the one that shows the shape of the data.

*Are the items findings, issues or flags?* Use a risk distribution, which is a bar chart of counts by severity.

*Are the items open-source software (OSS) licenses, contract types or matter categories?* Use a category breakdown, which is a pie or stacked bar of counts by type.

*Is the output a renewal register, deadline tracker or closing checklist?* Use a timeline, which puts dates in order as a "Gantt-lite" chart or a sorted table.

*Would more charts help?* One or two are allowed, and never more than two. The template's reasoning is that a dashboard with five charts is a report, and reports are harder to read than the table.

The table sits below the charts. It is sortable, filterable and color-coded by severity or status. Its columns come from the original output, trimmed to what fits on a screen, and any "details" or "notes" column goes last because that column is the one that gets truncated.

Colors come from a short palette set by the template's "Keep it boring" rules. Red, orange, yellow and green mark severity, gray is neutral, blue marks status, and nothing else is used. The same rules ban animations, frameworks and external fonts, on the grounds that "a dashboard that breaks offline is a dashboard that breaks."